**Is Claude Platform OAuth linked billing stable enough to build on yet?**

*We want our customers to pay for their own Claude API usage through our app. Before I commit a sprint to it, is this generally available?*

No. Claude Platform OAuth, which covers linked billing and the management of linked customers, is a Beta Service. That means prerelease software, provided under your agreement with Anthropic (for example the Commercial Terms of Service) and the Service Specific Terms. Endpoints, parameters and behavior can all change while the beta runs, and Anthropic warns that it might not be suitable for production use. Plan the sprint with that in mind: a call that you write today to check or unlink a customer could need changes before the beta ends.